**Same Claude model, different status on Bedrock**

*Anthropic lists Claude Sonnet 4.5 as retired, yet it still shows up for us on Amazon Bedrock. Is one of them wrong?*

Neither has to be. Amazon Bedrock, in both its `bedrock-mantle` and `bedrock-runtime` forms, is a partner-operated platform, and so is Claude Models on Google Cloud (Google managed). Partner-operated platforms choose their own retirement schedules, so a Claude model's lifecycle status and dates there can differ from what holds on the Claude API.

Claude Sonnet 4.5 is such a case. It was retired on Anthropic-operated platforms on November 30, 2026, and it is available as a deprecated model on Amazon Bedrock (`bedrock-runtime`). Check the model table for the partner platform you use. Note that the Anthropic managed Google Cloud offering is Anthropic-operated, unlike the Google managed one.